Messages API requests that never mention `thinking` still run with adaptive thinking on Claude Haiku 5.5, just as requests do that send `thinking: {"type": "adaptive"}`. Developers migrating from Claude Haiku 4.5 should plan for thinking behavior even where their code sets nothing. When a request to Claude Haiku 5.5 must run with no thinking, it has to say so explicitly by sending `thinking: {"type": "disabled"}`.